Investigating findings in eSentire Atlas through Claude draws on tools named `list_findings`, `get_finding` and `update_finding`. A separate tool, `get_signal_data`, is named for signal data. These four are included in the toolset of atlasFindings, the Claude marketplace plugin for searching, investigating and acting on Atlas data.